Opening a Zoom App in the Zoom client after web-based OAuth requires a URL such as `zoommtg://zoom.us/...` or similar, which the backend hands to the user by redirect:

```javascript
const { deeplink } = await response.json();
res.redirect(deeplink);
```

In the sample code of the partner-built Zoom plugin, from Anthropic's knowledge-work-plugins GitHub repository, `response` is the result of a POST request. That request carries an `Authorization: Bearer` header with the access token, `Content-Type: application/json`, and the body `{ action: '' }` passed through `JSON.stringify`. Its target is `https://api.zoom.us/v2/zoomapp/deeplink`.